Wen, a QA analyst, receives a link to a Claude Code cloud session from the developer whose fix she's testing. She's signed in to claude.ai and belongs to the same organization, yet the session won't load. It turns out the GitHub account she connected is her personal one, which has no rights to the company's private repository.

Some shared session links require repository access. On Enterprise and Team plans, that's the rule for cloud sessions with private repositories; on Max, Ultra, and Pro plans, it applies when the sharer turns on **Require repository access to view your shared sessions**. When the recipient's GitHub account can't read the repository, the link stays closed to them. The fix is on Wen's side: she needs to connect a GitHub account that can read the repository.